**Q: I run a platform team. How does Ramp decide which agent tooling deserves to become a shared platform?**

Ramp Staff Software Engineer Austin Ray described a mix of two inputs when he spoke with Boris Cherny for Anthropic's Office Hours series. The first is what he called "desire paths": people express a want for the same sort of thing, or they build the same thing separately. The platform team sees that and decides, in Ray's words, "okay, let's make a solid thing for this."

The second input is vision from the platform team itself, which looks ahead and concludes, as Ray put it, "we're going to need this when the model gets smarter."